# Porting Notes: Moving Claude Tag Credential Code from Python to Java, PHP, C# or Go

Teams that prototype against the Claude Tag API (beta, Claude Enterprise organizations only) in Python and then ship in another language must rename fields and change one empty-value check. The starting point is this Python SDK call, which stores a Google service account key as a credential on a Bundle:

```python
from pathlib import Path
import anthropic

client = anthropic.Anthropic()

credential = client.beta.organization.claude_tag.bundles.credentials.create(
    "capp_011CZkZjLP1cWxj5EtMmdgbq",
    display_name="Cloud Storage reports",
    allowed_hosts=["storage.googleapis.com"],
    auth={
        "type": "gcp_service_account_key",
        "key": Path("service-account-key.json").read_text(),
        "scope": "https://www.googleapis.com/auth/devstorage.read_only",
    },
)

print(credential.id)
```

The first argument is the Bundle ID, given by position. The printed value is the new credential's ID, which begins with `apc_`.

**Renaming.** Java and PHP spell fields in camelCase, while C# and Go capitalize the first letter too. The ID fields need extra care, because Java and PHP disagree on them.

| API name | Java | PHP | C# and Go |
| --- | --- | --- | --- |
| `display_name` | `displayName` | `displayName` | `DisplayName` |
| `allowed_hosts` | `allowedHosts` | `allowedHosts` | `AllowedHosts` |
| `read_only` | `readOnly` | `readOnly` | `ReadOnly` |
| `last_used_at` | `lastUsedAt` | `lastUsedAt` | `LastUsedAt` |
| `bundle_id` | `bundleId` | `bundleID` | `BundleID` |
| `bundle_credential_id` | `bundleCredentialId` | `bundleCredentialID` | `BundleCredentialID` |

**Response models.** A ported model should cover what the API adds to the submitted fields: `type`, fixed at `bundle_credential`; `id`; `bundle_id`; the boolean `read_only`, which is `true` on a read-only credential; and the RFC 3339 timestamps `created_at`, `updated_at` and `last_used_at`.

**The never-used check.** Python code tests `last_used_at` against `None`. The equivalent is `Optional.empty()` in Java, `time.Time{}` in Go, `nil` in Ruby and `None` in Rust, all standing for the API's `null`. In any language, a populated value can be older than the credential's latest use.